About one launch in ten calls for more than a standard launch review, by the figure in the README of Anthropic's claude-for-legal Product Counsel Plugin, which refers to "the 10% of launches that need depth." For the rest, the README advises against generating paperwork. When a single issue does need closer examination than the launch review gives it, the tool is the plugin's feature-risk-assessment skill.